# How to link a customer's Claude organization for Linked billing

Linked billing, in beta on the Claude API, lets a customer pay through their own Claude organization for the Claude usage in your product. These steps follow a customer called Acme.

1. **Register an OAuth app for your product.** Linked billing is part of Claude Platform OAuth and works through that app. Claude Platform OAuth is a Beta Service: expect that endpoints, parameters and behavior may change, and note that it might not be suitable for production use.

2. **Create a user profile for Acme.** A user profile is a record kept in your organization that represents one customer.

3. **Have someone at Acme click the "Link your Claude organization" button in your product.** That person then approves your app on Claude's approval page.

4. **Tell Acme who is able to approve.** The approver must hold the Admin role or the Billing role in Acme's Claude organization. The same person can also set a monthly spend cap for your app.

5. **Send Acme's requests from your back end.** Use your app's operator service account, a non-human account in your own Claude organization. It is the only account that can bill linked customers.

Completing the link creates a connection between Acme's Claude organization and the user profile from step 2. Acme's organization owns that connection, and the individual who approved it does not. If the approver later leaves Acme, the connection remains in place.